**`~/.claude/settings.json` in Claude Code**

`~/.claude/settings.json` is the global Claude Code settings file in your home directory. It uses the same format as a project's `settings.json`, covering permissions, hooks, model and environment variables. Use it for settings that you want in every project on the machine, like allow rules, a preferred model or a notification hook. It ranks below the project's settings files, the `--settings` flag and managed settings.